Choosing where Terraform keeps its records is the last open ticket for a theatre company's script-notes agent. A volunteer developer proposes committing the state file next to the code, assuming it holds nothing but resource IDs.

It holds more. When the Anthropic Terraform provider (beta) manages Claude Managed Agents resources, Terraform state keeps system prompts, memory content and inline skill files in plain text. Anyone able to read the state file can read the agent's instructions, the memories defined in Terraform and those skill files.

The state belongs in a backend that is encrypted and access-controlled. Secrets take a different path: they go in write-only arguments, whose names end in `_wo`, supplied from variables declared with `ephemeral = true`. A file that does belong in the repository is the lock file, `.terraform.lock.hcl`, which should be committed.